**Q: Why does my output of an Anthropic organization webhook URL fail with "Output refers to sensitive values"?**

A: Version 0.2.0 of the Anthropic Terraform provider (2026-12-15) marked the `url` of `anthropic_beta_organization_webhook`, and of its two data sources, as sensitive, because the URL can carry a credential. This was a breaking change. Plans show the attribute as `(sensitive value)`, and a root module output that passes it on fails with that message until you add this line to the output:

```hcl
sensitive = true
```